To set tool permissions on an MCP server that a plugin provides, Claude Desktop on 3P offers a `managedMcpServers` entry type that opens no connection. It overrides `orgPluginSettings` for that server, so omitting `toolPolicy` from it leaves the server without restrictions. The entry only has an effect when its `name` exactly matches what the plugin declares. This type is chosen by setting `transport` to `policy-only`, or by picking **Tool permissions only (plugin server)** in the in-app configuration window.

```json
"transport": "policy-only"
```